Priya maintains a documentation site. To make sure a notice got through, she had one Claude Code session send "the build is green" to her editing session three times in a row. The editing session did not get three copies, and she suspects messages are going missing.

The behavior is loop throttling in cross-session messaging, the feature that lets Claude pass text between a user's Claude Code sessions. In the receiving session, Claude Code rate-limits repeated messages per sender and drops identical repeats that arrive within a short window. Quickly resending the same text therefore adds nothing, and one message with the full status does the job.

Throttling doesn't catch every loop: two sessions on one machine that reply slowly enough can keep going. The feature needs v2.1.224 or later on macOS, Linux and WSL 2, and v2.1.234 or later on native Windows.